Sending a message in your name or altering an important file has real consequences, so tasks like these deserve your attention while Claude carries them out. Keep an eye on the work and look over the actions Claude takes. If something is heading the wrong way, you can halt the task or point Claude in a new direction before it finishes. Both options are part of the unified Claude experience, where chat and Cowork share a single conversation.